Long-running agent tasks should save progress outward along the way, through uploads or `git push`, and should steer clear of any command that does damage when repeated. These habits matter for self-hosted Claude Managed Agents on Docker Compose and Kubernetes, where a sandbox can stop mid-turn and a cut-off tool call may be rerun. The behavior they prepare for is the 1-hour sandbox limit, which no setting changes.